**Q: My prompt edits keep landing within run-to-run noise on our Claude app's eval. How do I make a change big enough to measure?**

Fix the targeted behavior at its root instead of rewording a line. In eval hill-climbing (iterating on a Claude-powered app against a fixed eval), a root fix usually takes one of two forms. You rewrite the section of the prompt or other artifact that causes the failure, or you add the rule or capability that is missing.

The reason is the noise floor, the score variation that appears between runs regardless of your change. An effect smaller than that floor gets kept or reverted largely by chance. Pick the one behavior you are targeting, find what produces it, and change that, even if the patch touches several places.